**Getting Claude to make live edits in Docs, Sheets, or Slides**

Reading a file is sometimes not enough. A person may want Claude to revise a Google Doc, change a spreadsheet in Google Sheets, or update a deck in Google Slides, with the edits made live. In the Claude apps, the integrations to turn to for editing those three kinds of files are the Google Workspace connectors.